**Briefing: Zoom SIP Phone and TSP user scopes, sorted by action**

The partner-built Zoom plugin in anthropics/knowledge-work-plugins keeps a table of Zoom Meeting API endpoints and their granular OAuth scopes in `skills/oauth/references/granular-scopes.md`. Each scope is written as `product:action:resource`, and variants end in `:admin` or `:master`. One endpoint can thus be listed as `meeting:read:summary`, `meeting:read:summary:admin` and `meeting:read:summary:master`. This briefing sorts two of the file's groups, SIP Phone and the user-related TSP endpoints, by the middle part of the name.

**`write`.** Enable SIP phone uses `sip_phone:write:sip_phone`. Adding a user's TSP account uses `tsp:write:tsp_account`.

**`read`.** List SIP phones uses `sip_phone:read:list_sip_phones`. Getting a user's TSP account uses `tsp:read:tsp_account`, and listing a user's TSP accounts uses `tsp:read:list_tsp_accounts`.

**`update`.** Update SIP phone uses `sip_phone:update:sip_phone`, and updating a TSP account uses `tsp:update:tsp_account`. "Set global dial-in URL for a TSP user" also falls here, under its own resource name, as `tsp:update:tsp_settings`.

**`delete`.** Delete SIP phone uses `sip_phone:delete:sip_phone`. Deleting a user's TSP account uses `tsp:delete:tsp_account`.

**Suffixes.** The two groups differ on this point. According to the plugin's reference, the four SIP Phone names above occur only with a suffix, as in `sip_phone:delete:sip_phone:admin` or `sip_phone:delete:sip_phone:master`. The six TSP scopes above are listed unsuffixed and also in `:admin` and `:master` versions, so the dial-in URL endpoint appears with `tsp:update:tsp_settings`, `tsp:update:tsp_settings:admin` and `tsp:update:tsp_settings:master`.